A logistics team that runs its Claude workloads on Amazon Bedrock inherits a pallet-tracking agent from a contractor. The agent reads depots' status pages correctly, but its requests go to the Claude API and not through Bedrock, and nobody sees a line that chose this.

The choice sits in the client constructor. An agent on the SDK browser or computer toolset that is built with the `Anthropic` client, written `Anthropic()` in Python and `new Anthropic()` in TypeScript, calls the Claude API.

To run the agent on another supported platform, create that platform's SDK client instead. Each platform's documentation page shows its client. Amazon Bedrock is supported, as are Claude Platform on AWS, Microsoft Foundry, and Claude Models on Google Cloud (Anthropic managed and Google managed). The toolsets are in beta on all of these and on the Claude API.